**Code review: request settings for Claude Sonnet 5.5 on Amazon Bedrock**

A pull request adds these settings for a service that reaches Claude Sonnet 5.5 through Amazon Bedrock. The author wants quick answers with no thinking beforehand.

```
model ID:    claude-sonnet-5-5
temperature: 0.2
top_k:       40
thinking:    {type: "disabled"}
```

**Comment 1, model ID.** The bare `claude-sonnet-5-5` is the ID for the Claude API, Claude Platform on AWS, Microsoft Foundry and both Google Cloud offerings (Google managed and Anthropic managed). Amazon Bedrock uses `anthropic.claude-sonnet-5-5`. If the service used Amazon Bedrock (bedrock-runtime), the ID would be `global.anthropic.claude-sonnet-5-5`.

**Comment 2, sampling.** Delete `temperature` and `top_k`. Claude Sonnet 5.5 answers either with a 400 error, and substituting `top_p` gives the same result.

**Comment 3, thinking.** The `"disabled"` type is another 400 error on Claude Sonnet 5.5. The model uses adaptive thinking, on by default, where it judges for itself how much to think. The lowest setting, `between_tools`, turns off up-front thinking and must be paired with `high` effort or below.

**Comment 4, tuning.** The effort parameter is the control for thinking depth, latency and cost, so choose its level for this workload. Avoid reaching for `budget_tokens`, which is the manual extended thinking mode of earlier Claude models.

Revised settings:

```
model ID: anthropic.claude-sonnet-5-5
thinking: {type: "between_tools"}
```